Having just signed in through the `ant` CLI, the developer of a climbing gym's route-description writer searches for the variable that tells Terraform about the sign-in. She is about to add an export line to her shell startup file.

No such line is needed. Every `ant auth login` makes its profile the active profile, and the Anthropic Terraform provider picks up the active one on its own when she runs Terraform at her terminal against the Claude API.

The startup file still deserves a look for a different reason. The provider follows a credential lookup order, and a variable that comes earlier in it, such as `ANTHROPIC_API_KEY`, takes priority over the login. If one is set, she unsets it:

```sh
unset ANTHROPIC_API_KEY
ant auth login
```